Priya, a solo developer, is about to launch a tool-using helpdesk agent on the Claude API and wants to know which speed settings are worth enabling before she runs any experiments. The Claude Cookbook's latency optimization guide (November 2, 2026) kept four sets of levers on for its example agent as clear wins:

- Prompt caching, which stops the same prompt prefix from being reprocessed on each call. On that agent's eval it cut cost by 85% with no impact on latency or accuracy.
- Streaming and a UI during thinking, which put something on screen sooner.
- A turn cap, a last-call message and a timeout, which bound the worst case at almost no cost.
- Structured answers, where responses go through an answer tool with fixed fields.

The 85% figure was measured on the guide's own tasks. Priya can adopt the four as her baseline and then test the other levers.